**Two Claude Code response events with one request ID**

A single API response in Claude Code can contain both text and a tool call that sends a message to the user. That yields two `claude_code.assistant_response` OpenTelemetry events: a text reply without `tool_use_id` and, in Claude Code v2.1.332 or later with response text included, a tool message with `tool_use_id`. The tool message points to the API response that held its call, so both events carry the same value in `request_id`.